**I do contract and tort disputes, no patent work at all. I assume the claim-chart skill in claude-for-legal's litigation plugin is useless to me?**

That assumption is mistaken. The **claim-chart** skill in Anthropic's litigation-legal plugin produces two kinds of chart. One is a patent claim chart, for infringement, invalidity or review. The other is a civil element chart, which works for any cause of action or defense. The skill maps a claim element by element, pin-cites every cell and performs gap detection. It also ships with a cause-of-action template library. Run `/litigation-legal:claim-chart` to build a chart or review one, and treat what comes back as a draft for attorney review.